The hiring-screener skill in Anthropic's Small Business plugin ranks three ways of obtaining its rubric, the list of what a job requires. First choice is the `job-post-builder` skill, which produces the post, the structured interview guide and the scoring rubric together, so if it ran, an agreed rubric already exists. Second is deriving one from the job post: Claude pulls out every stated requirement, responsibility and preference, then shows the result back for correction. Last is building it with the owner through fifteen minutes of questions, which is reserved for cases where no post exists.